An audit tool at a media company suddenly returns far less Claude history after an admin shortens how long conversations are kept. Weeks later the admin raises the number again, and the developer expects every old transcript to come back.

A change to the custom conversation retention period affects the Compliance API's local session endpoints (Claude Enterprise, sessions on users' machines) in two separate ways. The first concerns what is returned: the moment the setting changes, activity older than the organization's current period stops appearing in responses. The second concerns storage: every captured message is kept for whichever period applied at the time of its capture.

Raising the period afterward therefore cannot bring back content that has already expired. Because the first effect is immediate, the tool should finish any export of older activity before an admin shortens the period on the claude.ai Data and privacy page.